**A long-running local session started before our retention window but has recent activity. Will the Compliance API return all of it, part of it, or an error?**

Part of it. Local session transcripts (Claude Enterprise) honor the retention period. When the earliest calls have aged out, the transcript opens with a single `content_unavailable` placeholder whose `reason` is `retention_elapsed`, and the retained messages follow.

Once every call has aged out, `GET /v1/compliance/apps/sessions/local/{session_id}/messages` returns 404 Not Found. The same 404 covers sessions in organizations your key cannot read, sessions that do not exist, and sessions for which zero data retention is in effect. A malformed session ID is handled differently and returns 400 Bad Request.